A high school chemistry teacher named Devon has decided to pay for his Claude Pro subscription once a year rather than every month, but he can't find where to change it.

The switch from monthly to annual billing for the Claude Pro plan takes five steps:

1. Go to Settings > Billing.
2. Find the Pro subscription details and click "Adjust plan" beside them.
3. On the upgrade page that opens, select "Get Pro annual plan."
4. Check the annual price shown on the following screen.
5. Click "Confirm subscription."

As soon as Devon confirms, his billing period becomes annual, and his next billing date falls one year from the day he switched. Annual billing also costs him less than staying on the monthly schedule.